**I'm reading through the root-cause-capa skill in Claude for Manufacturing. Which of its own reference files load at which step?**

Four files in its `reference` folder are tied to steps. `reference/time-alignment.md` always loads at Step 1, which the skill calls its highest-risk step. At Step 2, `reference/pattern-checks.md` covers the four computed checks and how to report them. Steps 3 to 5 use `reference/8d-and-candidates.md` for causal chains, ranking and the eight disciplines of the 8D corrective action report. When the customer-facing pack is produced at Step 7, `reference/redaction.md` explains what comes out, what must stay, and the redaction diff.